After a real-estate listing generator moves to a cloud platform, it stops resuming half-written descriptions when Claude refuses. Every retry starts over. The Python code contains `if details.fallback_has_prefill_claim:`, and the flag isn't in the responses.

That truthiness check is the bug. In fallback credit, the beta Claude Platform feature (header `fallback-credit-2026-07-01`) that bills a retry with the refusal's credit token at cache read prices, some cloud platforms can leave `fallback_has_prefill_claim` out of `stop_details`. A missing flag should still lead to a continuation, meaning a retry that appends the partial response as an `assistant` message. Only an explicit `false` rules it out.

```python
details = response.stop_details
try_continuing = details.fallback_has_prefill_claim is not False
```

With `is not False`, both a true value and an absent one allow the attempt. If the API rejects it with a 400 error, resend the original request with the token.